# Using Claude to prepare for a sales deal from CRM data

Before an important call, a salesperson usually wants to know how similar deals went. The manual method is to search the CRM (the customer relationship management system where opportunities are recorded) and try to remember which past accounts resembled the current one. Claude replaces that search. It pulls comparable opportunities from the CRM, analyzes them in seconds, and shows the patterns that matter for the conversation ahead.

The workflow has one prerequisite, which is a connected CRM such as HubSpot or Salesforce. That connection is what allows Claude to search opportunities and pull deal data.

Once asked to prepare for a deal, Claude does three things. It searches the CRM for comparable deals. It identifies patterns that separate the wins from the losses. It then creates a deal preparation artifact, a brief containing the key insights and data points, which the salesperson can scan before the call.

The brief can report patterns across the whole set of deals:

- how long the sales cycle ran
- the average discount
- the main objections raised
- how win rate varied with cycle length

It can also carry supporting detail. A deal-by-deal breakdown shows the individual opportunities behind the averages. The names of the reps who won similar deals tell the salesperson which colleagues to learn from. Excerpts from CRM notes show how a buyer concern, such as integration or implementation timeline, surfaced in earlier deals.